Step 2 of the `/legal-clinic:client-intake` workflow, in Anthropic's legal-clinic plugin, is the practice-area-specific intake. It tells Claude to use the clinic's own template for the area, taken from `~/.claude/plugins/config/claude-for-legal/legal-clinic/CLAUDE.md`. Only if no template is provided does it fall back on the skill's default question lists, which cover four kinds of matter: immigration, housing, family and consumer. The last item on each default list is timeline urgency.